Hassan was told he is now a "member" of a Model Context Protocol (MCP) Working Group, and he is about to put "MCP Member" in his conference speaker bio. A colleague warns him that the word has two meanings.

The colleague is right. In SEP-2149 (MCP Group Governance and Charter Template, a Final process proposal created 2025-01-15), **WG Member** is a participation level inside one specific group. **Member** is a separate, org-wide role on the MCP Contributor Ladder, defined in the companion SEP-2148 alongside Maintainer, Core Maintainer and Lead Maintainer. Neither status implies the other: someone can be a WG Member of a group without holding org-wide Member status, and an org-wide Member need not be a WG Member of a given group.

Hassan should write "WG Member" and name the group. If he later wants to lead it, he must hold at least org-wide Member status.